# Two 403s compared: `linked_billing_required` and `user_profile_not_billable`

Both codes come from linked billing, the beta Claude Platform OAuth feature that lets a customer's Claude organization pay for your app's Claude API requests. They share a status but answer different questions. `/v1/messages` names the code in `error.details.error_code`. `/v1/chat/completions` doesn't send it, so follow every 403 entry that fits.

**`linked_billing_required`: "you can't pay for this yourself."** It goes to an organization that Anthropic has limited to billing customers. Three causes are checked in order:

1. No customer is billed: the request has neither `bill_to: "user_profile"` in `billing_policy` nor a customer's access token.
2. The user profile is linked to the organization that owns the app, which works only in **Testing** status. Switch to a customer's profile.
3. The profile's `access_type` is something other than `passthrough`. Update it with `"access_type": "passthrough"`, and expect the change to take about 10 minutes.

**`user_profile_not_billable`: "this customer can't be billed this way."** Start with the credential, which must be your app's operator service account or a customer's access token. An API key that isn't bound to a service account fails, and so does a service account that operates no OAuth app, such as a replaced operator. Next, check whether operator-only authentication is off, which makes the customer's token mandatory.

The customer's organization comes after that. Some organizations billed through a cloud marketplace can link but are ineligible, because the customer must pay Anthropic directly. New organizations can link before setting up billing; they buy credits, and you resend. You can't see either condition, so ask how they pay.